Omar, who coordinates alumni newsletters at a college, finds an email marketing plugin in the Claude marketplace. He assumes that appearing there means Anthropic has tested it and guarantees how it behaves.

The marketplace listing for the Campaign Monitor plugin says otherwise. Its warning reads: "Only use plugins from developers you trust. Anthropic does not control which tools developers make available and cannot verify that they will work as intended or that they won't change." Two reasons sit behind the advice. The developer, not Anthropic, chooses which tools are offered, and Anthropic cannot confirm that those tools will function as intended or stay the same. Before adding Campaign Monitor to Claude, Omar's question is whether he trusts the plugin's developer.